**Deferring some browser members but not others**

Mixed settings don't pass validation. If one enabled member of the browser use tool is deferred and another isn't, the Claude API responds with `invalid_request_error`. The entry below fails for that reason:

```json
{
  "type": "browser_toolset_20260801",
  "configs": {
    "navigate": { "defer_loading": false },
    "read_page": { "defer_loading": true }
  }
}
```

The setting sits in the right place here, under `configs` rather than on the entry, but `defer_loading` must match across every enabled member.